**Decision guide: matching your situation to the Intuit QuickBooks plugin for Claude**

Intuit QuickBooks is a Claude marketplace plugin for QuickBooks Online bookkeeping. The cases below pair common situations with what its marketplace listing says the plugin does.

**If you have never used QuickBooks.** The listing speaks to you directly: "New to QuickBooks? Create your company right in Claude and connect your bank to get started." Company creation happens in Claude, and connecting a bank is the other setup step the listing names.

**If you need financial reports.** According to the listing, the plugin runs reports such as the P&L (profit and loss), the balance sheet and cash flow. It also runs aging reports for A/R (accounts receivable, amounts owed to you) and A/P (accounts payable, amounts you owe), which group those amounts by how long they have been outstanding.

**If you bill customers.** The listing says the plugin can create and send three kinds of items: invoices, estimates and payment links.

**If you track what you spend and pay.** Bills, expenses and payments can be recorded through the plugin, the listing states.

**If you want to review before anything is sent or recorded.** For creating and sending invoices, estimates and payment links, and for recording bills, expenses and payments, the listing says a preview and your confirmation always come first.

**If you work with more than one company.** The listing describes switching between companies inside a single conversation, so someone looking after several businesses can move from one company's books to another's in the same exchange with Claude.